Claude Tag works in Slack. People write to it in a channel, a thread, or a direct message, and it replies in that same place. In a channel, mentioning `@Claude` guarantees that it picks the message up, as in "@Claude can you investigate?" The product is available to organizations on Team and Enterprise plans on Anthropic's first-party service.